**Starting the app triggers a configuration check**

A user who opens the app just after an administrator edits a Claude for Government portal setting does not depend on the timer alone for the app to look for that edit. Each launch of Claude Desktop prompts a fresh re-check with Claude for Government. The timed re-check continues in addition to this, at roughly 10-minute intervals on version 1.46388.1 and later and at roughly 30-minute intervals on older versions.